**Timeline: AirOps from workflow builder to agent runtime**

Anthropic's case study on AirOps, a platform for AI search visibility and content creation, traces the product through these stages.

**1. API-based workflows.** AirOps began with Claude's API for content workflows. The workflow builder behind its early customer results depended on a person at four points: spotting the underperforming page, deciding what to do, triggering the workflow and verifying the output.

**2. The scale limit.** That arrangement was workable for updating dozens of pages. Most teams, however, need to handle thousands of pieces of content across multiple brands and channels.

**3. Adopting the SDK.** AirOps took up the Claude Agent SDK, a collection of tools for building agents on top of Claude Code, and turned its product from a workflow tool into an agent runtime. Its agents run on "playbooks", which are execution instructions that give them dynamic, adaptive behavior. Claude interprets a playbook, chooses which AirOps tools to call, and works across sections instead of following a rigid sequence.

**4. Production in weeks.** The first SDK prototype reached production within weeks, and prototype-to-production timelines went from months to weeks. CEO Alex Halliday said earlier orchestration frameworks "were brittle" and that setup decisions sometimes forced full refactors. With the SDK, he said, "Time to quality went from 60 hours to 5 hours."

**5. A different engineering workload.** By Halliday's account, engineers once spent much of their time rerouting LLM calls, updating schemas and dealing with orchestration configurations. They now concentrate on output quality and the human-to-agent experience.

In the year before the case study, AirOps also multiplied revenue by five and doubled internal productivity.